**Q: Connector down on report day. Does the run get skipped?**

It still goes out. A connector is the link between Claude and one of your data sources, and the report-pack skill in Anthropic's Small Business plugin tells Claude not to skip a run because one of them failed. The pack ships with the gap named. In practice, the `report-builder` skill marks the affected metric "n/a" and names the source that was down, and the rest of the report is delivered as usual. The skill reasons that a pack with one gap and a note is useful, while a silent Monday reads as a broken plugin and the owner stops expecting the report.